**Getting a TypeScript project ready to trace Claude requests**

To see spans for Claude requests in a TypeScript project that has no OpenTelemetry SDK yet, you add four `@opentelemetry` packages alongside the newest Anthropic TypeScript SDK:

```bash
npm install @anthropic-ai/sdk@latest
npm install @opentelemetry/api @opentelemetry/sdk-trace @opentelemetry/context-async-hooks @opentelemetry/core
```

Those four supply the OpenTelemetry SDK and a console exporter for printing spans. A project already using the OpenTelemetry SDK runs only the first command, which installs or upgrades `@anthropic-ai/sdk`.